A customer-owned Amazon S3 bucket that already passed testing for Enterprise Frontier Safeguards (in beta) can still be refused at its first workspace save. Later changes to an IAM role, the KMS key, a bucket setting or an AWS organization policy are one possible reason. Use by a different Anthropic organization is the other, covering part of the setup or, with fixed role names, the AWS account. Failures appear in a Claude Console dialog, because at that first save Anthropic repeats the checks from **Test setup**.